**`system_actor`, `agent_actor`, `anthropic_actor` and `scim_directory_sync_actor`**

These four values of `actor.type` appear in Claude Compliance API activity records:

- `system_actor`: automated background processing by Anthropic systems, with no user or customer credential. The optional `service` names the process when it is known.
- `agent_actor`: an agent acting under its own identity instead of a user's, identified by `agent_id`.
- `anthropic_actor`: has an optional `email_address`.
- `scim_directory_sync_actor`: has `directory_id`, `workos_event_id` and an optional `idp_connection_type`.

```json
{ "type": "agent_actor", "agent_id": "cagt_01HX..." }
```